# Runbook review: leaked MCP tunnel token (Claude Enterprise)

A platform team submitted this draft for review:

```text
1. Start once misuse of the token is confirmed.
2. Use this runbook for every tunnel and every exposure.
3. Retry the revoke until it works.
4. Wait for open connections to close.
5. Run every command against mcp-tunnel.
6. Always deploy new connect tokens.
```

**Line 1.** The trigger is too late. Respond when a connect or setup token is found where others can read it, or when copying is suspected. Anyone with a copy of a connect token could take requests meant for your MCP servers.

**Line 2.** Two checks come first, in order. A tunnel page with a **Beta** badge, a **Beta token**, or no **Connect tokens** section starts at the research preview tunnel response. Next, if both token kinds, stored keys, a host, an Owner's account or anything else could be exposed, check whether to respond to a compromise. This procedure covers only one kind of exposed token.

**Line 3.** Two failed revokes mean switching to the compromised MCP tunnel response.

**Line 4.** Delete it. Once the revoke succeeds, the response continues while a connect token's open connections are still ending.

**Line 5.** Unless a step says otherwise, Helm commands use `values.yaml` and `mcp-tunnel`, but an install with a different name substitutes that name in every step and command. Docker Compose commands run in the install's deployment directory. For Argo CD or `kubectl apply`, including Kustomize, use the Helm instructions where the tool has none of its own.

**Line 6.** Make it conditional, since this last step applies only to a connect token leak. The draft also needs the certificate and token check between the revoke and this step.